`clear_at_least` is an optional floor on the `clear_tool_uses_20250919` strategy of Claude API context editing (beta). It names the fewest tokens that one activation must clear. When the API cannot reach that amount, it does not apply the strategy at all. The option exists because clearing tool results invalidates cached prompt prefixes, and a small saving may not justify that. No floor is set by default. A Python edit with a 5,000-token floor:

```python
edit = {
    "type": "clear_tool_uses_20250919",
    "clear_at_least": {"type": "input_tokens", "value": 5000},
}
```